A board game publisher keeps reminding designers not to upload superseded rulebooks to Claude, and reminders aren't working. Its developer wants a decision made at the moment of upload.

File checks, a beta part of Inference hooks for Claude Enterprise organizations only, do this. When a member uploads a file that a check covers, Anthropic sends the AI security server a file frame before the file is stored or reaches Claude, and one verdict decides that upload. The frame has `type` `"file"` and a `file` object, with no `messages` or `model`. It uses the same endpoint, headers and signature as other frames.

```python
if frame["type"] == "file":
    name = frame["file"]["file_name"]
```

Only organizations with **Check files** on receive these frames. **Test connection** doesn't send one, so a passing test leaves this Python branch unexercised.